# Questions and answers: Claude Haiku 4.5 and Claude Haiku 5.5 in a cached chat agent

These answers concern prompt caching on the Claude API, where a request reuses an identical prefix from an earlier request, for agents that run with thinking enabled.

**Do both Haiku versions keep earlier thinking blocks?**
No. Claude Haiku 5.5 preserves previous-turn thinking blocks by default. Haiku models up to and including Haiku 4.5 strip the previously cached ones from context once a regular user message arrives, meaning a message that is not a tool result.

**Why does the stripping matter for caching?**
The cache matches on a prefix. On Haiku 4.5, every message that follows the first stripped block drops out of the cache. On Haiku 5.5, the same regular user message leaves the messages cache valid.

**How would I notice it?**
Watch `cache_creation_input_tokens` in the `usage` object. In an agent loop it jumps on the turns where a plain user message comes after tool use.

**Is this only a Haiku difference?**
The other families have their own boundaries. Opus models earlier than 4.5 and Sonnet models earlier than 4.6 strip. Opus 4.5 and later (including Claude Opus 5.6), Sonnet 4.6 and later, Claude Fable 5, 5.1 and 5.2, Claude Mythos 5, 5.1 and 5.2, and Mythos Preview preserve.

**Can Haiku 5.5 change effort mid-conversation and keep its cache?**
It can, with thinking on only, through the effort-change system message behind the beta header `mid-conversation-output-config-2026-07-01`. That form is also offered on Fable 5.1 and 5.2, Mythos 5.1 and 5.2, Opus 5, 5.5 and 5.6, and Sonnet 5.5 and 5.6. Haiku 4.5 is not listed for it. Neither are Claude Opus 4.8, Fable 5 and Mythos 5, although those three accept ordinary mid-conversation system messages.